**`skipMcpDiscovery` in the Claude Agent SDK for TypeScript**

`skipMcpDiscovery: true` is a per-plugin setting in the `plugins` option of the Claude Agent SDK for TypeScript, accepted since version 0.3.172. With it, skills and hooks load from the plugin path while the engine does not re-read the plugin's `.mcp.json`. It is intended for a host that manages the plugin's MCP (Model Context Protocol) connections itself.

```ts
// set on an individual entry of the plugins option
skipMcpDiscovery: true
```